**Q: One of our Claude Enterprise members got an automatic spend raise, and I'd like them to keep it. If I save the same number again, does that lock it in?**

No. On a per-user spend limit with an automatic raise (the read-only `auto_raise` field in the Claude API's beta organization endpoints), setting the same amount leaves the raise in place, and Anthropic still reverts the limit.

Setting a different amount before the revert, through the API or in claude.ai, is what ends the raise for good. Then `auto_raise` becomes `null` and the limit is not reverted, even if a later write sets the raised amount again. This doesn't rule out future raises: a later period's automatic approval can start a new one on the same limit.